A Claude Code user whose terminal session suddenly shows a notice starting with `Your organization now manages MCP servers on this computer` is seeing an administrator's file take effect while the session was open. Trying `claude mcp add` from then on produces `Cannot add MCP server: enterprise MCP configuration is active and has exclusive control over MCP servers`. Both messages trace back to `managed-mcp.json`, which holds the organization's fixed MCP server set.